**Enterprise Grid shared channels and Claude Tag bundles**

A Slack channel shared across workspaces in an Enterprise Grid is an exception to how Claude Tag normally grants access. Ordinarily a channel receives the bundles (sets of access that an admin attaches) added to its workspace and to the channel itself. In a channel shared across the Grid's workspaces, neither kind takes effect: bundles on the channel don't apply, and bundles on its workspace don't apply either.